Gym chains pay for the workout plans that their trainers generate in a coaching app, but the app's maker absorbs the cost of the in-app help chat. After connecting the first chain, a developer opens a ticket to replace the trainer's ID with the chain's ID in every Claude API call.

Only some calls need that change. In Linked billing (beta, on Claude Platform), requests that the customer pays for send the ID of the customer's linked user profile. Requests that the maker pays for can keep sending the person's own profile ID. A help-chat call in the Python SDK leaves `billing_policy` out, which makes the beta header optional:

```python
import anthropic

client = anthropic.Anthropic()

message = client.messages.create(
    model="claude-opus-5-6",
    max_tokens=1024,
    messages=[{"role": "user", "content": "How do I export a plan?"}],
    user_profile_id="uprof_01HV9Z",  # the trainer's own profile
)
```

If Anthropic has limited the maker's organization to billing customers, the Claude API refuses self-paid requests with `linked_billing_required`.